**Finding noisy alerts and linking fixes in a handoff**

A team that wants a backlog of alerts to tune can get it from the on-call handoff itself. In the handoff prompt for Claude Cowork, include the instruction "list any alert that fired more than 3 times so we can tune it". When the goal is to let the incoming engineer reach the fix for an unresolved issue in one click, the line to include is "for anything still open, link the relevant runbook".